**Sorting token-renewal problems by cause**

Kwame administers integrations at a hospitality chain, and every stored-login problem lands in one queue labelled "auth issue". He wants to route renewal problems to the people who can fix them.

The Claude API beta endpoint `mcp_oauth_validate` probes an MCP OAuth credential in a vault, and its `refresh` object reports on the refresh-token exchange attempted on a 401. The `refresh.status` field has four values:

- `"succeeded"`: the token endpoint returned a new access token.
- `"failed"`: the token endpoint returned an error response, detailed in `refresh.http_response`.
- `"connect_error"`: a DNS, TLS or connection error kept the token endpoint from being reached.
- `"no_refresh_token"`: the credential has no stored refresh token, so no exchange was attempted.

Kwame routes tickets on this field. A `"succeeded"` refresh does not settle the verdict, since the top-level `status` can be `"unknown"` when the new access token wasn't tested.